An architect at a greeting card studio is about to connect the company's own encryption key and asks how far the resulting log of Anthropic staff views will reach.

Attaching a customer-managed encryption key (CMEK) can turn on Access Transparency. The first matching case sets the scope:

1. Offering Enterprise Frontier Safeguards to customers: for the organization carrying those customers' traffic, it turns on one workspace at a time, not organization-wide.
2. Claude Platform, Claude Platform on AWS, or Claude Models on Google Cloud (Anthropic managed): only the workspace that the key is attached to.
3. Claude Enterprise: the whole organization, though content in claude.ai isn't covered.

The studio uses Claude Platform and doesn't offer Enterprise Frontier Safeguards to anyone, so case 2 applies. A key on its card-writing workspace leaves the prototype workspace unaffected.